**Answers for account managers: when a customer asks your company for ZDR**

These answers apply to vendors building on the Claude API whom Anthropic told that their customers ("end customers") apply to Anthropic directly for zero data retention (ZDR) on Covered Models.

*Do we decide whether the customer gets ZDR?*
No. The customer applies in Anthropic's Verification Portal (portal.anthropic.com), using an enrollment link that we send, and Anthropic reviews the application.

*How long should I tell them it takes?*
Anthropic's review can take several weeks.

*Can I offer a link to every account?*
Refer only customers who need ZDR and are likely to qualify. A customer has to satisfy three conditions together. Anthropic must be able to verify it from public records as an established company, it must hold a direct agreement with us, and it must use our product for its own internal business use.

*One account buys API access from us. Does it qualify?*
That account has a `passthrough` user profile, and a company that buys API access from us can't obtain ZDR by this route.

*The customer sees an application for Enterprise Frontier Safeguards and thinks the link is wrong.*
The link is right. End customers complete the Enterprise Frontier Safeguards application, found under **Programs** in the portal, even when ZDR is the only thing they want.

*Who on their side should open the link?*
An admin of their Anthropic organization, since nobody else can apply. A customer without an Anthropic organization creates one from the link.

*They say Anthropic approved them already.*
Then they link the user profile that we created for them, and they skip the application.